A private equity firm that has to decide where its operating partners should spend time on AI needs one ranked action list covering many companies. Building that list means taking in quarterly updates and financials from multiple portfolio companies, finding the quick wins at each, and ordering the highest-leverage opportunities together. Anthropic packages this scan as "Portfolio AI Readiness", the skill named `ai-readiness` in the private-equity vertical plugin of the anthropics/financial-services repository on GitHub.